Data processing workflows that would otherwise exceed token limits can be handled, Anthropic says, when an agent saves intermediate results to memory and raw data is cleared from its context. Research agents follow a related pattern: key findings are stored, old search results are removed, and the resulting knowledge bases improve performance over time. Anthropic gave both use cases on September 29, 2025 for the Claude Developer Platform, where the storing is done by the memory tool and the clearing by context editing.